**When a plugin's pre-approved tools still ask in Claude Desktop**

A person using Claude Desktop may be prompted for a tool even though a plugin loaded by the app pre-approves it. This behavior dates from v3.1623.4, released on 2026-10-22, and it depends on the organization's Claude Code managed settings (for example `managed-settings.json`). The prompt appears where those settings set `allowManagedPermissionRulesOnly`, so that is the key for an administrator to look for.